Instructions that say to use "a workspace with EFS on" have an insurance-quoting developer searching for something the company doesn't have. Its product serves Claude to brokerages through Amazon Bedrock, and one brokerage uses Enterprise Frontier Safeguards (EFS), which keeps retained prompts and responses in storage the customer controls.

That wording describes Claude Platform. On Bedrock, the counterpart is the end customer's project. Each end customer with EFS is isolated in their own Bedrock project in the platform's AWS account, linked to a user profile that identifies them to Anthropic. This command enrolls a project:

```bash
aws bedrock put-trusted-access-program-project-enrollment \
  --program-identifier anthropic-efs \
  --project-identifier "$PROJECT_ID" \
  --opt-in enabled \
  --region us-east-1
```

Every EFS request goes to the `bedrock-runtime` endpoint in the project's Region and names both the project and its linked profile. A missing or different profile causes a 400 error, while a request naming no project can be served without EFS and with no error.